A volunteer who maintains an SDK for the Model Context Protocol (MCP) in her evenings reads that a retiring feature gets a year of notice. She takes this as a hard deadline and worries about racing the calendar.

The year is a floor. SEP-2596, the Specification Feature Lifecycle and Deprecation Policy created 2026-04-17, sets twelve months as the minimum time a feature stays Deprecated before it can be removed. Removal is permissive rather than automatic: after twelve months Core Maintainers may remove the feature, and they may also leave it Deprecated for as long as the ecosystem needs, possibly much longer.

She can treat month twelve as the earliest removal point when planning migration support. One exception applies to new deprecations. For an active security risk, Core Maintainers can approve expedited removal, which must still leave at least ninety days.